**Does the proxy rewrite or drop my query string?**

*My MCP server reads a query parameter, and I'm nervous the tunnel proxy will eat it while choosing a route. How does it choose, anyway?*

Your parameter arrives intact. The MCP tunnel proxy on Claude Platform (research preview) forwards the request path and query string to the upstream MCP server unchanged, and neither plays any part in matching. Only the hostname decides the route, in two steps. The proxy first looks for an exact match on the incoming hostname among the `routes` keys. Failing that, it strips the `tunnel_domain` suffix (the tunnel's assigned base domain) and matches the subdomain that remains. Two requests to the same hostname with different paths therefore reach the same upstream.